One limit concerns what the traffic contains, and a second concerns who the company has an agreement with. First, traffic that includes protected health information (PHI) stays out of Enterprise Frontier Safeguards (EFS) on Amazon Bedrock, a beta, no matter what has been signed with the cloud provider. Second, a company can be shut out of EFS on Bedrock for now because of an agreement with Anthropic. In both cases the contract in question is a Business Associate Agreement (BAA).